**Bringing specialized knowledge into a slash command**

To give a Claude Code slash command access to specialized knowledge, such as a plugin's standards for API documentation, the author mentions a plugin skill by name in the prompt. A phrase like "Use the api-docs-standards skill" is what triggers the invocation. This depends on the named skill being present in `plugin/skills/`. The command's text should state why the skill is used and what it supplies. These points make up the skill integration pattern taught by command-development, part of the plugin-dev plugin in anthropics/claude-plugins-official.